During code review, a team lead notices that a colleague wrote the parameter shape twice, once for validation and once as a TypeScript interface, and then re-checked every value inside the handler. The mcp-builder skill's Node/TypeScript guide, published in Anthropic's anthropics/skills repository for v1 of `@modelcontextprotocol/sdk`, avoids both repetitions. It derives the handler's parameter type from the Zod validation schema with `z.infer`:

```typescript
// Type definition from Zod schema
type UserSearchInput = z.infer<typeof UserSearchInputSchema>;
```

The handler is then typed as `async (params: UserSearchInput) => {...}`. A comment in the guide's sample handler says "Input validation is handled by Zod schema", so the function works with parameters that have already been validated and passes `params.query`, `params.limit` and `params.offset` straight into its API request. The guide is meant only for projects that already depend on v1.